`agent_id`, `deployment_id` and `environment_id` are dimensions for Claude Managed Agents usage on the Claude API's beta endpoint `GET /v1/organizations/analytics/usage`. `agent_id` identifies the agent whose session incurred the usage. `deployment_id` identifies the deployment that started the session, and `environment_id` the environment that the session ran in. Each field is populated only when it is listed in `group_by[]`, and each is null for usage outside a managed session. `deployment_id` has one more null case: sessions that no deployment started.